On the last evening of the quarter, a junior accountant has a draft income statement on screen that he produced with Anthropic's Finance & Accounting plugin for Claude. He wonders whether it can go straight into the company's financial reporting, since the numbers look tidy.

It should be reviewed first. The plugin's README in anthropics/knowledge-work-plugins states that the plugin "assists with finance and accounting workflows but does not provide financial, tax, or audit advice." It also says: "All outputs should be reviewed by qualified financial professionals before use in financial reporting, regulatory filings, or audit documentation." The warning covers all outputs, so a statement, a journal entry and a testing workpaper are treated alike. He sends the draft to a qualified reviewer on his team before it is used.